**Q: I'm new to the Claude API and don't want to guess at model names. Is there some call that tells me what's on offer, and another to look up just one?**

Yes, the Claude API beta reference has one endpoint for each job. List Models returns the available models, and Get a Model returns a specific model that you name in the path:

```
GET /v1/models
GET /v1/models/{model_id}
```

Both use the GET method. Call `/v1/models` when you want to see which models are available. Call `/v1/models/{model_id}`, with the placeholder replaced by the model's ID, when you already know which single model you want to look up.